Three credentials are available to the developer of a stargazing app, who needs a script that makes a colleague an admin of the Claude Console organization. Which one will the Admin API accept for managing admins?

| Credential | Manages admins? |
| --- | --- |
| Access token from signing in with the `ant` CLI | Yes, if the person signing in is an admin. With IP allowlisting on, the token must be used from an address on the list. |
| Access token from a federation rule with the `org:admin` scope | No |
| API key | Only if an admin has turned on the exception for API keys. A personal key or service account key also needs a linked account that is an admin. |

The developer is already an admin, so signing in with the `ant` CLI and using that access token works without enabling the exception.